Running the same comparison twice between a Managed Agents orchestrator team and a lone frontier agent will not consume the same number of tokens, since volumes shift between runs. What carries over is the structure of the bill, with cheap workers absorbing the reading while the frontier orchestrator plans and synthesizes. For that reason the figure the Claude Cookbook orchestrator-pattern notebook prints as `solo_cost / split_cost`, the solo/split cost ratio, counts as one sample and not as a fixed multiplier.